Board approval, meaning approval by Anthropic's Board of Directors, is required before a sale of Anthropic shares can be valid. When someone purports to sell Anthropic shares without proper board approval, the transaction is invalid under the transfer restrictions in the company's bylaws. Anthropic would not recognize the purported buyer as a stockholder, and that buyer would have no stockholder rights.